Thinking and the visible reply draw on the same token allowance when a request goes to Claude Haiku 5.5, whose model ID is `claude-haiku-5-5`. Since thinking is this model's default behavior, even a request for one word needs an allowance that covers both parts. The parameter that sets it is `max_tokens`, and Anthropic's Python example of batch classification with the Claude Message Batches API sets it to 1024.

```python
Request(
    custom_id="classify-0",
    params=MessageCreateParamsNonStreaming(
        model="claude-haiku-5-5",
        max_tokens=1024,  # includes thinking
        output_config={"effort": "low"},
        messages=[{
            "role": "user",
            "content": "Classify as positive/negative/neutral (one word): It's okay, nothing special."
        }]
    )
)
```